A researcher who writes analysis scripts notices that her follow-up suggestions sometimes begin with a slash and name one of her own commands. She is curious how the suggester learned about them, and whether a setting controls it.

The setting is `suggestSkills`, an option of the next-steps plugin in the anthropics/claude-plugins-community repository. The plugin proposes up to three next prompts after each turn, and `suggestSkills` tells the suggester which skills and slash commands the session has. Its default is `true`, so this happens without any configuration.

That list comes from `$.command.list` and covers plugin, user and MCP commands with their descriptions. It goes into the question the plugin asks a fork of the session, which is how a suggestion such as `/code-review high` can appear. If she prefers the suggester not to be told about her commands, `suggestSkills` is the option to change.